With several MCP (Model Context Protocol) servers available at once, a bare tool name in an Agent Skill's instructions doesn't say which server holds the tool. Claude might then fail to find it, and the result can be a "tool not found" error. Multiple servers make the problem more likely, but the authoring rule applies to every MCP reference in a Skill: put the server's name first, add a colon, then give the tool. This is the fully qualified format, written `ServerName:tool_name`.